`mcpAppWidgetsEnabled` is the boolean key behind "Interactive content" in Claude Desktop on 3P (third-party deployments), available since 4.4212.0. It lets Claude answer with images, or with a chart, quiz, itinerary or other card. Claude finds images where web search uses Brave. On the computer, connectors' widgets (MCP Apps) show whether the key is on or off. Organizations that record Claude's responses with OpenTelemetry should know that the cards are missing from those records.